**What URL do I type to reach the browser console for self-hosted Claude Managed Agents, and what credentials does it want?**

Use the address your applications already call. If they send API requests to `https://cma.example.com`, open `https://cma.example.com/` in a browser, because the server serves the console at the same address as its API.

On that page, click **Continue with SSO**. You then sign in through your identity provider. The server API key is not an alternative here: the console doesn't accept it. If the console reports that logging in isn't set up on this server, an administrator needs to set up sign-in before you can get in.